An install of self-hosted Claude Managed Agents may already trust one private certificate authority when a new Model Context Protocol (MCP) host arrives signed by another. Extend what exists: add the certificate to the file that `SSL_CERT_FILE` names in `.env` on Docker Compose, or to `ca.pem` in the ConfigMap that `server.trustedCA.configMapName` names on Kubernetes. Whether trust is new or extended, the server receives the certificate first, and allowing the host and applying that change follow. For a first-time setup, the authority's certificate is saved as `ca.pem`.